SEP-3398, titled Release Cycle Updates, is a Process proposal for the Model Context Protocol (MCP) that was created on 2026-09-17 and accepted on 2026-10-14. It assigns two release managers to every MCP specification release, one primary and one secondary. Candidates are Maintainers who nominate themselves. A candidate is selected only with affirmative votes from more than half of all eligible Core Maintainers, and voter eligibility follows the voting rules in SEP-3398 itself.